Replacing a legacy workspace key on Claude Platform with a personal or service account key is a four-step procedure:

1. Decide the key type: personal for a tool that only you run, service account for a shared or unattended workload.
2. Create the new key, scoped to the old key's workspace unless the integration needs more than one.
3. Deploy it wherever the integration reads its key.
4. Retire the old key: disable it, confirm that requests still succeed, then delete it.